Kenji is on call when a developer sends a screenshot of a `431` error that began right after she signed in. He searches the server's logs and the audit trail for her requests, finds nothing, and starts to suspect that her traffic never arrived.

The empty search doesn't show that. The Claude apps gateway writes no log line and no audit event for requests that it rejects with `431` because their headers are too large. It rejects them when headers total more than 256 KiB, or more than `limits.max_request_header_bytes` if that is set, and versions before v2.1.284 reject them above 16 KiB. With no gateway record to read, Kenji should check the gateway version, that setting, and whether the developer belongs to many identity provider groups, which can cause `431` after sign-in.